**Retry scan**

**Retry scan** runs the security scan of a plugin or skill again in a Claude Team or Enterprise organization. An Owner finds it by opening the menu on the item's page in **Organization settings**. When the item's scan warns, fails, or couldn't run, that same page displays a notice stating the result and the reason for it.